A fourth-grade teacher gives only a lesson title, and several lessons in her curriculum have similar names. She doesn't want tiers built on the wrong one.

When `find_curriculum_lessons` returns multiple Illustrative Mathematics candidates from the Learning Commons Knowledge Graph, Anthropic's `k12-lesson-differentiation` skill has Claude echo each `fullOrdinalName` and `lessonName` back to the teacher to confirm. After confirmation, it calls:

```
find_materials_for_lesson(lessonIdentifier, materialSource=["lesson", "activity"])
```

Claude extracts three things: activity names and sequence, problem types and unknown positions addressed, and discourse moves. These ground the tier tasks in the lesson's actual structure, and student-facing text must not be reproduced verbatim. This lookup happens only when Illustrative Mathematics is the confirmed curriculum and the teacher named the lesson instead of uploading or linking it.